Send, then listen, looks like a natural order, yet it loses events in a Claude Managed Agents session. The session reports its activity over an SSE (server-sent events) stream, and that stream does not deliver anything that happened before it opened. Events occurring between the user message and the late connection never arrive on it. Reversing the steps avoids the gap: open the stream, then send the message. In the Java SDK's beta namespace that means `streamStreaming(...)` comes before `send(...)` on `client.beta().sessions().events()`, an order called stream-first.